An application can rewrite its own history between Claude API calls in ways that are easy to miss, such as re-rendering the system prompt or trimming old tool results. On models with preserved thinking (Opus 5.5+ and Sonnet 5.5+ among them), a thinking block's `signature` records the conversation that produced it, so a rewrite loses the later reasoning or fails the request. Finding these edits means capturing the request bodies and diffing consecutive pairs, which is the job of the script `prefix_diff.py`. For a capture named `conversation-0001.jsonl`, the command is:

```text
python3 shared/preserved-thinking-migration/prefix_diff.py captures/conversation-0001.jsonl
```